**Before I remove a departing developer from our Claude Console organization, which of the keys he touched will break and which stay live?**

Sort them by key type, because removal affects only some of them.

These stop working when he is removed:
- His personal keys.
- Keys he created in the Claude Code workspace, where each key is bound to the member who created it.

These keep working:
- Service account keys he created. They stop if their service account is archived.
- Workspace API keys outside the Claude Code workspace.

Move anything that depends on the first group before you remove him, whether by hand or with the Claude Admin API, and review the second group separately, since his removal won't disable those keys.